**Wording the request for a situating snippet**

Leo is building search for a library of technical reports. He wants Claude to write a brief note on where each passage fits in its report, with no extra commentary that would end up in his index, and he is unsure how to phrase the request.

This is the prompt step of contextual retrieval. A prompt for Claude can state the purpose, wrap the source text in `<document>` tags and the chunk in `<chunk>` tags, and close by restricting the answer:

```python
prompt = f"""
Write a short and succinct snippet of text to situate this chunk within the
overall source document for the purposes of improving search retrieval of the chunk.

Here is the original source document:
<document>
{source_text}
</document>

Here is the chunk we want to situate within the whole document:
<chunk>
{text_chunk}
</chunk>

Answer only with the succinct context and nothing else.
"""
```

In this Python f-string, `source_text` holds Leo's report and `text_chunk` holds the passage.